**No developer time in the budget**

Priyanka runs operations at a small commercial lender. She would like her nCino administrator to be able to ask Claude about configuration, but her one developer is booked for months, and she assumes that linking the two systems is a programming project.

According to its Claude marketplace listing, the nCino MCP connects with no custom integration code. It is built on the Model Context Protocol, the open protocol that gives the connector the "MCP" in its name. The connector links Claude to an nCino environment and supplies two tools, `search` and `execute`, which discover and invoke nCino capabilities.

Priyanka does not need to schedule her developer to write an integration. The listing offers an "Add to Claude" button, and the administrator authenticates with their nCino identity through OAuth 2.0.